The logs of a real-estate listing assistant show three kinds of IDs that look alike, and the developer building its admin page can't tell which contains which. All three come from Claude Managed Agents memory (public beta), whose object model has three levels.

At the top is the memory store, with an ID that starts with `memstore_`. It is scoped to a workspace and is the object attached to sessions through `resources[]`. Inside it are memories, with `mem_` IDs. Each memory is scoped to its store and is one text file addressed by `path`. Below each memory are memory versions, with `memver_` IDs, which are scoped to that memory and hold one immutable snapshot per mutation.

The admin page can follow the same nesting: a workspace's stores, then a store's memories, then a memory's versions.